A moderation-queue tool marks a job as finished whenever its agent goes quiet. While preparing to move to a new Claude model, the developer wants to tell completed jobs from ones that the model declined.

In Claude Managed Agents (beta), the signal arrives on the `session.status_idle` event, which a session emits when the agent has nothing more to do. The turn counts as refused if either `stop_details` or `stop_reason` has the type `refusal`, so the client checks both fields. In the Python SDK's event loop:

```python
if event.type == "session.status_idle":
    refused = (
        (event.stop_details and event.stop_details.type == "refusal")
        or (event.stop_reason and event.stop_reason.type == "refusal")
    )
```

Java and PHP name these fields `stopDetails` and `stopReason`, while C# and Go use `StopDetails` and `StopReason`. The check has a limit: a refusal that gives no details can look like an ordinary end of turn.